**Predicting whether and how Claude will run in a workflow**

Two questions settle what happens when a GitHub workflow reaches the action's step. The first is whether a `prompt` input exists; if so, the result is agent mode, the mode for automation. If it does not, the second question is whether @claude was mentioned, and a mention leads to tag mode, the mode for interaction. With no prompt and no mention, nothing is done. This three-way outcome is the automatic mode detection logic of Claude Code Action (anthropics/claude-code-action), found on its Experimental Features page.